**A pairing session on what a Claude fallback adds to the bill**

*Junior:* Claude Opus 5.5 refused my 20,000-token request before any output, and I resent it to Claude Opus 4.8 as the fallback model. Does the retry replace the first charge?

*Senior:* No, it is added. A retry is billed separately at the second model's prices. Your input was uncached, and we will assume the same token count on both models. Claude Opus 4.8 costs $0.10 for input at $5 per million and $0.025 for its 1,000-token answer at $25 per million.

*Junior:* That makes $0.125.

*Senior:* That is the total in USD if the refusal was unbilled. If its category was a billed one, add $0.08 for 20,000 tokens at $4 per million on Claude Opus 5.5, which gives $0.205.

*Junior:* What if the conversation had been cached on Claude Opus 5.5?

*Senior:* Each prompt cache belongs to one model, so the retry would write the conversation to the cache of Claude Opus 4.8. Fallback credit exists for that case. With it, the part that was already cached is billed at the read price instead.

*Junior:* The user will send another message soon. Should it go to Claude Opus 5.5 again?

*Senior:* To limit spend, keep the conversation on the model that answered, Claude Opus 4.8. You skip an attempt that would probably be declined a second time. In exchange, you go without Claude Opus 5.5 for those turns.